Finding tickets, contacts or accounts in Zoho Desk from Claude is the job of three search tools, named `searchTickets`, `searchContacts` and `searchAccounts`. Retrieving an account or a contact is done with `getAccount` or `getContact`, and creating a task with `createTask`. These MCP tools are provided by the Zoho Desk plugin listed in the Claude marketplace.